A data analyst named Tomás uses Claude Code inside VS Code while cleaning survey scripts. He saw a colleague's redesigned chat panel and sessions list and wanted the same layout, along with a way back if he disliked it.

That redesign is New Look, and one setting in the Claude Code extension for VS Code controls it. Tomás opens VS Code settings, goes to the User tab, and checks New Look, whose setting name is:

```
claudeCode.newLook
```

He then reloads the window, which is the second step of turning it on. If he later prefers the earlier design, the same New Look setting turns it off, so there is no separate switch to find. His extension needs to be version 2.1.333 or later for New Look to work.